A product designer's script sends Claude two screenshots, an old layout and a new one, and asks what changed in the fine print. Its enlarging function always crops from the first picture, even when the second one matters.

The zoom tool in the Claude Cookbook, written for the Anthropic Python SDK, handles several images through an `image_index` parameter: 0 selects the first image, 1 the second, and the default is 0. When the index is out of range, the tool returns a text block containing an error message.

```python
@beta_tool
def zoom(x1: int, y1: int, x2: int, y2: int, image_index: int = 0) -> list:
    """Zoom into a rectangular region of an image to see it magnified.

    Args:
        image_index: Which image to zoom into (0 for the first image, 1 for the second).
    """
    if not 0 <= image_index < len(originals):
        return [{"type": "text", "text": f"Error: image_index {image_index} is out of range"}]
    return handle_zoom(originals[image_index], views[image_index].size, x1, y1, x2, y2)
```

`originals` holds the full-resolution images, `views` holds the resized copies that Claude sees, and `handle_zoom()` crops and magnifies.